# Briefing for Pilot Leads: Claude Cowork, Months 2-3

**Scope.** In the rollout framework of Anthropic's guide "Deploying Claude across your organization," the Pilot phase covers Months 2-3. Two or three champion teams, the early-adopting groups picked in Month 1, run real workflows in Claude Cowork against clear evaluation criteria and demo their wins to adjacent teams.

**Weekly check-ins.** These meetings are not meant for micromanaging. Pilot teams surface edge cases fast, and the guide wants them heard while fresh so that they can be acted on before a broader rollout.

**Live demonstrations.** Champions should show the impact in front of their teams. The guide's example is a legal team that watches a four-hour contract review happen in forty-five minutes on a real contract it recognizes, and it predicts that such a team will become champions too.

**What to watch.** Expected signs are measurable time savings, champions building and scheduling custom skills, and pull from other teams. Hours saved are only part of the picture, because the guide says the signal of a working pilot is champions starting to write their own skills.

**How progress looks for one person.** A sales rep has been running call preparation by hand. Turning that workflow into a /call-prep skill takes her from adoption Level 1 to Level 2, and the skill becomes an asset that the rest of the organization can inherit. Scheduling it to run before every calendar event tagged "external" puts her at Level 3.

**Number to report.** Count the champion-authored skills that exist when the pilot ends. The guide calls this the leading indicator for the Scale phase, Months 4-6.